**We manage more than one Anthropic organization. Am I right that the `rlg_...` IDs from the workspace rate limits data source match across them?**

You are. In the `anthropic_workspace_rate_limits` data source of the Anthropic Terraform provider, each group type under `items.group` (`batch`, `files`, `model_group`, `skills`, `token_count` and `web_search`) has a read-only String `id`. It is an opaque identifier of the rate-limit group, for example `rlg_01VPTCmyiu5ZLsWkcxYG2pY8`. That group ID is the same in every organization, and it never changes.

Keep it apart from the identifier of the rate-limit entry itself. The entry's own identifier differs per organization, so it won't match from one organization to the next.